Memory files can remain on a sandbox's disk after the worker that served the session is gone. With self-hosted sandboxes in Claude Managed Agents, a beta feature, this happens when the worker exits and its teardown never runs. Removing the stale working copy of the memory store falls to you. So do controlling permissions on the directory and keeping sessions apart where they use the same filesystem. The path to check is `/mnt/memory/`.